Forbidding extra fields, validating whenever a value is assigned, and auto-stripping whitespace from strings can all be switched on in one line of a Pydantic model. That line is `model_config = ConfigDict(str_strip_whitespace=True, validate_assignment=True, extra='forbid')`. Anthropic's mcp-builder skill uses these settings in the sample tool input model of its Python MCP Server Implementation Guide, which covers MCP (Model Context Protocol) servers written with FastMCP.